A sales director's quarterly grid passes its check with no errors, yet the March total looks low. Anthropic's xlsx skill, in the anthropics/skills repository, warns about exactly this gap. Its script `recalc.py` has LibreOffice compute the formulas and reports any errors, but a successful run proves that formulas evaluate, not that they are right. An off-by-one range, such as a sum that stops one row short, or a reference to the wrong row still produces a number, so the file comes out clean and error-free with wrong figures in it. The skill's remedy comes earlier in the work: Claude is to write 2–3 formulas first and check that they pull the expected values before building out a grid.